Debugging a wine-pairing feature for a restaurant menu app, a developer prints Claude's reasoning to see why it matched a dessert with a dry red. The printed line is blank on every request, although the recommendation arrives normally.

The blank comes from a default. On Fable 5/5.1/5.2, Mythos 5/5.1/5.2, Opus 4.7+ and Sonnet 5+, the thinking display setting defaults to omitted, which returns empty thinking text. Readable text is opt-in.

In the Anthropic C# SDK, the opt-in is the `Display` property of `ThinkingConfigAdaptive`, the class for adaptive thinking:

```csharp
var response = await client.Messages.Create(new MessageCreateParams
{
    Model = "claude-opus-5-6",
    MaxTokens = 16000,
    Thinking = new ThinkingConfigAdaptive { Display = Display.Summarized },
    Messages = [new UserMessageParam { Content = "Pair a wine with lemon tart." }],
});
```

With `Display.Summarized` set, the `Thinking` property of each `ThinkingBlock` carries text that the developer can print.